Python 3.10 or later is the version to have on your `PATH` if Claude Code runs on Amazon Bedrock, Google Cloud's Agent Platform, or another third-party provider and you want model-backed security reviews of Claude's changes. The same version is needed for the agentic review of commits Claude makes. These requirements come from the security-guidance plugin, whose baseline is lower: Python 3.7 or later satisfies its general prerequisite, but not those two cases.